**What a POST to `action_urls` under a user profile calls**

A `POST` request whose path begins with `/v1/user_profiles/`, continues with a profile's ID and ends in `/action_urls` asks the Claude API for a Verification Portal link for that profile's end customer. Written as a template, the route is `/v1/user_profiles/{user_profile_id}/action_urls`. This method and path together make up the Create Action URL endpoint of the beta user profiles API.